**Q: Say I'm a non-lawyer and I answer that no attorney has seen the offer. What happens then?**

The hiring-review skill in Anthropic's employment-legal plugin provides a brief to bring to an attorney. It covers the candidate, role and jurisdiction where they'll actually work, the exempt/non-exempt classification call and why, the restrictive covenants and their enforceability, jurisdiction-specific requirements, and open questions. It lists what could go wrong: misclassification liability, an unenforceable non-compete, a missing required notice, or conflicting at-will language. It also suggests questions to ask, such as which notices need to go with the letter. If you need to find a legal professional, it points to your professional regulator for a referral service, for example a state bar in the US or the SRA/Bar Standards Board in England & Wales.